**Q: Product counsel here. The ai-governance-legal scenarios are all about internal tools like resume screening, so there's nothing for companies shipping AI features, right?**

That's mistaken. The cold-start interview for the ai-governance-legal plugin, in Anthropic's claude-for-legal repository, has a separate set of prompts for builders and product AI. In one, a PM wants to add a feature that surfaces personalized content recommendations based on user behavior. In another, a product team wants to use AI to score leads and prioritize sales outreach. The third describes a feature that makes automated decisions without human review in the loop, and it asks, "What triggers a review requirement?" Resume screening belongs to the other set, written for deployers using AI internally.